**Q: Does `web_search_20260318` have a twin in web fetch? The dates seem to line up, except for one odd fetch version.**

Mostly they pair up. Both are server tools on the Claude API, and their versions are keyed to capabilities:

- `web_search_20250305` and `web_fetch_20250910` are the predecessors.
- `web_search_20260209` and `web_fetch_20260209` add dynamic content filtering.
- `web_search_20260318` and `web_fetch_20260318` add response-inclusion control.

The odd one is `web_fetch_20260309`, which adds a cache-bypass option and has no web search counterpart at that date.

Every one of these versions, old and new, is current, and none needs a beta header. Decide by whether you need the capability that a version adds, and check that your model supports that version.